**Q: If I let the Claude API skill in Claude Code add prompt caching, where do the breakpoints end up? I'd like some idea before I review the diff.**

There is one concrete data point. Anthropic used the skill on the code behind its own caching measurements, and there it set three explicit cache breakpoints, the markers that tell the Claude API where a cacheable prefix ends. One went on the system block. The other two went on the two most recent user turns, one each.

The prompt that invokes the skill in Claude Code is:

```text
/claude-api add prompt caching to this integration
```

Treat that layout as what happened on that codebase, and check the placement in your own diff. If you would rather not manage explicit breakpoints at all, automatic caching places them for you.